**Briefing: What OpenSciEd Confirmation Changes in a `k12-lesson-differentiation` Science Plan**

OpenSciEd is a curriculum that Anthropic's `k12-lesson-differentiation` skill checks for when differentiating a science lesson. Use is confirmed when the teacher says so or when the uploaded lesson shows its structural markers. Confirmation alters two parts of the teacher plan template.

**Learning Objective.** Every plan has one objective statement shared by the Below, At and Above tiers. In an OpenSciEd-confirmed plan, that statement follows a set pattern: "Students will figure out [DCI element] by using [SEP] to make sense of [phenomenon]." DCI is the disciplinary core idea, and SEP is the science and engineering practice.

**Whole-class phases.** These sections always give teacher facilitation moves, key questions and a statement of what not to do. With OpenSciEd confirmed, they also carry a consensus model update move and a reference to the Driving Question Board (DQB).

**Closing sections with no OpenSciEd variant.** The template ends the same way in either case. The Anchor Activity repeats the student-facing task printed on all three worksheets, pulled with `from_shared: anchor_activity`, and adds a single teacher-only line saying when to deploy it. That activity must require the foregrounded SEP. Two rationale sections follow, "Why this works (1)" and "Why this works (2)". The first explains one specific tier design choice with its reasoning, and the second does the same for another choice. Next Steps is the final section.